**If the usage data shows the fallback ran, can I record `response.model` as the one that answered?**

Only after one more check, because the fallback model can refuse too. For beta server-side refusal fallbacks on the Claude API (for example `claude-fable-5-2` backed by `claude-opus-4-8`), combine two signals in Python:

```python
fallback_ran = any(
    entry.type == "fallback_message" for entry in response.usage.iterations or []
)
if fallback_ran and response.stop_reason != "refusal":
    print(f"Served by {response.model}")
```

The `"fallback_message"` entry is the dependable signal since it also appears on sticky turns, which have no `fallback` content block to inspect. The `or []` keeps the loop working when `iterations` has no value. A final `stop_reason` of `"refusal"` means every model in the chain declined, so no model served the request.